**Keeping an ongoing outage at the top of the report**

A downtime log sorted by minutes would push an unfinished outage to the bottom if its length were recorded as zero. To prevent that, a machine still down when the report runs gets a null duration, comes first among the exceptions, and is left out of the minutes ranking with the omission stated openly. The field holding that null is `duration_minutes`, which is never set to zero. The rule belongs to breakdown-to-next-report, the Claude for Manufacturing skill that carries a breakdown diagnosis into the next production report.